An events coordinator finds three files in Box with nearly the same title, each claiming to describe how the company presents itself, and she needs the current one before ordering booth copy. Tribe AI's Brand Voice plugin for Claude Cowork addresses this in the Box tips of its discover-brand skill: search for recently modified brand documents to find the latest version. The remaining tips concern where to look and how to filter. Shared folders with company-wide access should be checked, along with folders shared with the marketing or brand team. Box metadata search can then narrow the results by content type or by custom attributes. These tips are written in the skill's `search-strategies.md` reference file.